**Claude Code says image processing is unavailable and it couldn't read dimensions from the file header. What now?**

Convert the file to PNG, JPEG, GIF, or WebP, then attach the converted copy. The full message looks like this:

```text
Unable to resize image — image processing is unavailable and dimensions could not be read from the file header. Please convert the image to PNG, JPEG, GIF, or WebP.
```

Changing the format helps because of how Claude Code checks size. For those four formats, Claude Code can confirm an image's dimensions by reading the file header, so it doesn't have to decode the image to do so.